**Conflict handling in the advisor tool's suggested prompt**

For the advisor tool (`advisor_20260301`, beta on the Claude API), Anthropic's suggested advice-handling block covers the case where data the executor model already retrieved points one way and the advisor model points another. The executor should not switch silently. It makes one more advisor call that states the conflict:

```text
I found X, you suggest Y, which constraint breaks the tie?
```

The advisor saw the evidence but may have underweighted it, and this reconcile call costs less than committing to the wrong branch.